**What it takes to make a Claude application reliable**

A developer who wants a dependable application on the Claude API has two questions to answer: how can the prompt be written better, and how well does it really perform? Good wording alone leaves the second question open. The techniques that improve how a prompt is written are called prompt engineering. The practice of measuring whether the resulting prompt does its job is called prompt evaluation, and reliable AI applications depend on understanding both.